**`StrictHostKeyChecking yes` for Claude Desktop devices**

Set in the OpenSSH client's system-wide configuration file, such as `/etc/ssh/ssh_config`, `StrictHostKeyChecking yes` stops Claude Desktop from asking users to trust host keys that aren't on record:

```
Host *
    StrictHostKeyChecking yes
```

First distribute the host keys in the system-wide `known_hosts` file, such as `/etc/ssh/ssh_known_hosts`, or distribute a host certificate authority. The configuration file also governs other uses of the client, such as `git` over SSH. A user can override the setting, and `ssh` accepts a key that the user adds to their own `known_hosts` file.